**My company is bringing me onto its Claude organization. Do I lose my personal credits?**

*I've got usage credits on my personal Pro account and I'm about to move over to work's organization. Is that money just gone?*

If you bought the credits directly from Anthropic, they're refunded. Usage credits, the pay-as-you-go balance on Pro, Max, and Ultra plans, are refunded in four account situations:

- You upgrade to Team in place.
- You move your personal account to an organization, for example with Bring what you can.
- You close your personal account with Start fresh.
- Your account closes at a domain claim deadline.

The refund covers only credits purchased directly from Anthropic, and credits you've already used are never refunded. Simply deleting the account is a different action and forfeits the remaining balance.